A game studio's build server starts one goroutine per agent session to follow asset-processing jobs. The developer has handled the case where the agent finishes its turn and goes idle, and is listing the other points at which a goroutine should stop reading and return.

Claude Managed Agents has a status event for a terminated session. In the Go SDK's beta API it is `anthropic.BetaManagedAgentsSessionStatusTerminatedEvent`, and receiving it is a signal to exit the event loop. The case has no condition to test, unlike the idle event, where the stop reason `requires_action` (waiting on the application) means staying in the loop:

```go
events:
for stream.Next() {
    switch event := stream.Current().AsAny().(type) {
    case anthropic.BetaManagedAgentsSessionStatusIdleEvent:
        if event.StopReason.Type != "requires_action" {
            break events
        }
    case anthropic.BetaManagedAgentsSessionStatusTerminatedEvent:
        break events
    }
}
if err := stream.Err(); err != nil {
    panic(err)
}
```

The stream itself is opened with `client.Beta.Sessions.Events.StreamEvents` and closed by `defer stream.Close()`.